**Question from a platform engineer:** Our company is on Claude Enterprise. My plan is to manage Claude Tag Bundle credentials from CI and treat the API as generally available. What should I know before wiring this up?

**Answer:** It is not generally available yet. The Claude Tag API is a beta feature, and its beta header value is `experimental-claude-tag-2026-10-21`. Your plan qualifies on eligibility, because access is restricted to Claude Enterprise organizations and yours is one. For authentication, each request to a Bundle's credential endpoints carries an Enterprise Admin API key along with the Claude Tag API headers, so that is the key your CI job needs. All of those endpoints live under `https://api.anthropic.com/v1/organizations/claude_tag/bundles/{bundle_id}`, where `{bundle_id}` identifies the Bundle whose credentials you are managing.